An assistant that calls tools and also shows its words live produces a series of messages, each with its own events. The Claude API TypeScript SDK mirrors that shape with an outer `for await` over messages and an inner `for await` over each message's events. The piece that provides both levels is the beta tool runner, `client.beta.messages.toolRunner`, created with `stream: true`.

```typescript
// client is new Anthropic(); getWeather comes from betaZodTool({ ... })
const runner = client.beta.messages.toolRunner({
  model: "claude-opus-5-6",
  max_tokens: 64000,
  tools: [getWeather],
  messages: [{ role: "user", content: "Is it warmer in Rome or Madrid?" }],
  stream: true,
});

for await (const messageStream of runner) {
  for await (const event of messageStream) {
    if (
      event.type === "content_block_delta" &&
      event.delta.type === "text_delta"
    ) {
      process.stdout.write(event.delta.text);
    }
  }
}
```